Android and iOS cannot be assumed to match when an app uses the Zoom Meeting SDK through React Native, because parity between them is not guaranteed. Two measures go with that caveat: per-platform settings are tuned independently, and runtime fallback handling is added for unsupported feature flags. Both come from the support/field workforce app scenario of the partner-built Zoom plugin in Anthropic's knowledge-work-plugins GitHub repository.